`values.yaml` and `mcp-tunnel` are the defaults behind the Helm commands for replacing a Claude Enterprise MCP tunnel's connect token: the first is the values file and the second is the install name. They hold unless a particular step says otherwise. For an install that has another name, put that name wherever `mcp-tunnel` appears in its steps and commands, such as `kubectl -n mcp-tunnel`. The substitution also covers the commands on pages that the procedure links to.